Editors working with a video-editing assistant on Claude Fable 5.1 hit two snags. Long sessions need condensing in the background while the newest turns stay intact, and the stock-footage connector sends a fresh tool list whenever it reconnects. Both cost the model its earlier reasoning.

Claude Fable 5.1 has preserved thinking, under which the Claude API treats rewritten history or a changed `tools` set as an edit that invalidates later `thinking` blocks. Two newer betas give these cases an append-only form, meaning nothing already sent changes:

- `compact-2026-09-04` (on-demand compaction) covers background and keep-tail compaction.
- `inline-tools-2026-09-15` covers tools learned mid-session, same-name tool changes and connectors that re-list.

Check availability on your platform before building on either. The Compaction and preserved thinking page names the models and platforms for `compact-2026-09-04`. Where a beta is available, measure it as one more scheme beside the existing ones.